**Can a second person get the emailed proof when I accept Anthropic's Business Associate Agreement for Claude Platform on AWS, or do I have to forward it?**

One extra recipient is possible, under conditions. Accepting the Business Associate Agreement (BAA), a step in enabling HIPAA readiness, makes Anthropic email a record of the acceptance to the address entered during account setup. You may enter one more address for a copy, provided you do it before you accept and it shares the domain of the setup address.

The option is unavailable when the setup address belongs to a public email provider. Also be aware that the record might not be emailed at all if any workspace has a customer-managed encryption key. In that case, download the BAA from the **HIPAA compliance** card in the Claude Console after accepting.